**Q: So if I turn on self-hosted sandboxes for Claude Managed Agents, the entire agent runs on my own servers, right?**

No, only tool execution moves. With self-hosted sandboxes, which Anthropic announced in public beta at Code w/ Claude London 2026, the agent's tools run in an environment you configure. The agent loop, which handles orchestration, context management and error recovery, stays on Anthropic's infrastructure. The sandbox also doesn't have to sit on your own servers: you can use your own infrastructure or a managed provider such as Cloudflare, Daytona, Modal or Vercel.